**Turning off the check on paths written into `-c` scripts**

By default, Claude Code looks inside a script passed to `sh`, `bash`, `zsh` or a similar POSIX shell with `-c`, and notices when `rm` or `rmdir` targets a protected directory there. These protected directories are called critical paths, and the home directory, written `~`, is one of them. You can switch this off for the case where the critical path is typed directly in the script. Do so by putting `CLAUDE_CODE_DISABLE_INLINE_SHELL_RM_PROMPT=1` in the environment from which Claude Code is started.